# Troubleshooting: a Claude Code managed-settings profile stopped applying to a team

**Symptom.** An organization assigns Claude Code managed-settings profiles to user groups, and one team's profile no longer applies.

**Where to look.** Query the Claude Compliance API at `GET /v1/compliance/activities` and check these activity types.

**The group was deleted.** Deleting a group that has an assigned profile means the profile no longer applies through that group. The feed records this as `org_claude_code_managed_settings_assignment_deactivated`. Compare its `group_id` (the deleted group, `rbac_group_...`) with the team's group, and its `profile_id` (`cmsp_...`) with the profile that had been assigned. The optional `rank` gives the group's place in the ranked list of assignments, counted from 0, so a rank of 0 means the group was first.

**The profile was deleted.** Look for `org_claude_code_managed_settings_profile_deleted` with the matching `profile_id`. It holds two version numbers: `previous_version` is the last live version before the deletion, and `current_version` is the number that the deletion recorded. Use `previous_version` to identify the last version that was live.

**The serving mode changed.** Managed settings are served either from a single organization-wide settings document or from group-based profiles. A switch between them appears as `org_claude_code_managed_settings_mode_updated`.

**The list lost its catch-all.** A team that belongs to no listed group may have depended on the catch-all profile. In the latest `org_claude_code_managed_settings_assignments_updated` record, check `catch_all_profile_id`, the `cmsp_...` ID of the profile for users in no listed group. It is unset when the list has no catch-all.